**What tools does the Intuit TurboTax plugin for Claude expose? Exact names, please.**

The Claude marketplace listing for Intuit TurboTax shows three tools:

- `tax_filing_options`
- `tax_estimate`
- `expert_search`

All three names are lowercase with underscores between the words. The listing gives the tools by name only, but its description of the plugin covers three matching activities: discovering filing options, getting fast federal tax estimates that show a refund or amount owed, and connecting with tax pros when a user is ready for expert help. The listing describes the tools for estimates and filing options as "Intuit TurboTax-powered."